# Questions and answers about the files in the single agent loop kit

Anthropic's single agent loop kit contains a Claude Code skill, single-agent-loop, for moving subagents into one main agent loop.

**How is the skill organized?**
`SKILL.md` is the front door. It is short and directs attention to one step file at a time. `00-audit.md` inventories the subagents and assigns verdicts, and `01-baseline.md` reuses, fills or builds evals and scores today's system. `02-merge.md` joins two subagents that always run together, `03-fold.md` turns one into a skill and tools, and `04-as-tool.md` keeps one but calls it as a tool with a structured result. `05-upkeep.md` shrinks the prompt, prunes skills and settles ownership.

**Does it expect a particular agent framework?**
No. Whatever orchestration code the repo holds is what the skill reads.

**Where does it write its notes?**
They go in a `single-loop/` folder in the user's repo.

**What do the scripts in `skill/scripts/` do?**
Given a trace export, `coupling_map.py` reports which subagents carry the traffic and which run together. Task completion, latency, model calls, tokens and cost for two eval runs appear side by side in `compare.py`. With `chain_coverage.py`, a dropped handoff cannot go unseen, because it verifies that every chain of subagents used in production has an eval task. `estimate.py` uses an already measured run to estimate tokens for the next, then places the estimate beside the actual.

**Is there a finished loop to study?**
Yes. `reference_loop/loop.py` is a small one, meant for reading and copying. Its features are tool search, skills on demand, parallel tool batches, a write gate, budgets and an optional verifier.